**Worked Example: Matching Questions About One Company to PitchBook Premium Tools**

Suppose an analyst at a PitchBook client wants to study a single private company using PitchBook Premium, the Claude marketplace listing powered by PitchBook's MCP (Model Context Protocol) server. The listing names 23 tools, all starting with `pitchbook_`. In this example each of the analyst's questions is paired with the tool whose name fits it.

*Finding the company.* The general search tool is `pitchbook_search`, and the profile tool is `pitchbook_get_profile`. A second search tool, `pitchbook_search_document_titles`, is named for the titles of documents.

*Following the money.* Three names begin with `pitchbook_get_company_`. A question about past transactions matches `pitchbook_get_company_deals`, one about who has invested matches `pitchbook_get_company_investors`, and one about financial figures matches `pitchbook_get_company_financials`.

*Looking at the people.* For the team, the matching name is `pitchbook_get_team_members`. For headcount, it is `pitchbook_get_employee_counts`.

*Comparing with others.* When the analyst wants peers, `pitchbook_get_similar_companies` is the closest fit, and `pitchbook_get_public_equity_data` is the tool named for public equity data.

*Estimating value and exit.* Two further tools remain relevant. The valuation estimates tool is `pitchbook_get_valuation_estimates`, and the VC (venture capital) exit predictor is `pitchbook_get_vc_exit_predictor`.

The exercise touches 12 of the 23 tools: three for search and profiles, seven related to companies, and the two for valuation estimates and exit prediction.